A junior investigator's first draft treats getting a participant's agreement as one signature at enrollment. His mentor says the wording is too thin and suggests he look at model language.

He finds it in Section 10.1.1.2 of the NIH/FDA clinical protocol template in Anthropic's anthropics/healthcare clinical-trial-protocol skill. The example text, offered as a guide to customize, describes informed consent as a process that starts before the individual agrees to participate and continues throughout participation. The investigator explains the study's purposes, procedures and potential risks, and participants' rights, in terms suited to the participant's comprehension. Participants can review the form, which is approved by the Institutional Review Board (IRB), and ask questions before signing. They should also have the chance to discuss the study with family or surrogates, or think it over. He can adopt this text as written or tailor it.